"Deploying Claude Enterprise with Confidence" is a Claude Academy course written for the admin who leads or assists with a company's Claude Enterprise rollout, and specifically for the Owner. The reason is access: the five rollout decisions it covers (Structure & Identity, Access, Governance, Spend, and Visibility) are organization-wide settings, and they take Owner-level access. Every "you" in the lessons assumes the reader sits in that seat.